Hana runs a small web agency and is reviewing five ideas her developers have for Claude Code slash commands. She wants a test for which of them should prompt the person with questions while running.

The command-development skill of the plugin-dev plugin gives five situations that call for the AskUserQuestion tool, which shows the user questions with labeled, described options:

1. Multiple-choice decisions that need explanations.
2. Complex options that require context to choose.
3. Multi-select scenarios, where several items are chosen.
4. Preference gathering for configuration.
5. Interactive workflows that adapt based on answers.

A command that picks an authentication method among OAuth 2.0, JWT and Session matches the first situation, because each choice needs a line of explanation. A command that turns on any mix of monitoring, backups and CI/CD matches the third. The skill's reasoning is that such input doesn't work well with simple arguments.